**Q: How do I see my Claude Code usage with the HIPAA configuration on? The analytics aren't showing up.**

Claude Code usage analytics is not available while the HIPAA configuration is applied to a Claude Enterprise organization, and an Owner has no setting that enables it. That configuration is the organization setting that brings Claude Code and Cowork sessions on a member's own computer (local mode) under the Business Associate Agreement (BAA).

The usage reports in the Claude Code terminal still work. These three are available without any action from an Owner, and the BAA covers them:

```
/usage
/stats
/insights
```